The founder of a small sensor manufacturer is surprised when her adviser suggests that her biggest customer, and also a large industrial group that keeps acquiring sensor businesses, might bid for her company. Neither is a rival, so she asks why they would be interested.

Both fit categories of strategic acquirer in the buyer-list skill of the Investment Banking plugin in Anthropic's anthropics/financial-services repository. Her customer is a vertical integrator, which the skill defines as a customer or supplier that could integrate vertically. The rationale for such a buyer is supply chain control, margin capture and strategic lock-in. The industrial group is a platform builder, a large company building a platform in the space through M&A (mergers and acquisitions). Its rationale is a tuck-in acquisition or filling a capability gap. The skill's other two categories are direct competitors and adjacent players.